**Someone set up plugins on our old Claude Tag channel in claude.ai. After I replace the channel via Terraform, do those carry over?**

They stay behind. A channel's list of plugins is configuration that Terraform doesn't show, and the new channel gets none of that configuration. It doesn't get the old channel's sessions or memory either. Since changing `slack` on the channel resource removes the old channel from Claude Tag with no undo, do two things before you apply:

- Open the old channel in claude.ai and note any configuration that Terraform doesn't show.
- Export the transcripts that you must keep. Transcripts name the channel by its agent ID.

The Claude Tag API behind the provider is a beta for Claude Enterprise organizations only.